Confirming that session duration, the IP allowlist, single sign-on enforcement, content redaction and retention windows agree with a written baseline can be done without administrator access to the Console. Those controls are reported, as they are currently enforced, through Anthropic's Compliance API. Request `GET /v1/compliance/organizations/{org_uuid}/settings`, known as the effective organization settings endpoint, and compare the returned values for that linked organization with the baseline.